Anthropic's recommended use for Claude Fable 5.2 is work where nobody needs frequent updates, because the model does well on long-running asynchronous tasks. Interactive products can raise the number of updates by pairing two techniques: a harness reminder sent as a turn-scoped system message (beta) after silent steps, and system prompt text asking for an opening line and a closing recap. Even with both in place, expect runs of several tool calls between one update and the next.